A channel that a whole Slack Enterprise Grid shares might be missing when you list channels by a workspace's ID in the beta Claude Tag API, available to Claude Enterprise organizations only. Try List Slack Channels again with a different value in `slack_workspace_id` (`slackWorkspaceId` in Java, `slackWorkspaceID` in PHP, `SlackWorkspaceID` in C# and Go). Such a channel can be stored under the Grid itself, and its `slack.workspace_id` (Java `slack.workspaceId`, PHP `slack.workspaceID`, C# and Go `Slack.WorkspaceID`) then begins with `E`. The value to pass is the Grid's Slack org ID.